A support supervisor at an electronics retailer has years of past chats on file and one unresolved question: which moments still need a person, and which can an AI handle with some freedom?

Cresta Conductor, the agent builder that Cresta runs on the Claude Agent SDK, draws on historical conversations to help teams identify where a human should stay in the loop and where the model can be given room to adapt. Setting those boundaries does not finish the job. Developers still need to test the deterministic pieces, the parts held to explicit business rules and controlled tool behavior, against the requirements they are meant to enforce. They also need to revise those tests as the underlying business rules change. If the retailer alters its return window, the tests that enforce the old window have to be updated.